"Quality, classroom-ready resources for anything" is the tagline of one of the plugins in the Claude marketplace on claude.com. The phrase describes teaching material meant to be ready for use in a classroom, and the plugin it belongs to is Diffit. Anyone browsing the marketplace's plugins section will find those words at the top of Diffit's listing, above the "Add to Claude" link.